A garden center's stock agent has an executor that can capture the screen, click and type, and nobody ever wrote a way to enlarge part of the picture. That was harmless with the earlier version of Claude's computer use tool, where `enable_zoom` is `false` unless set. The developer is about to adopt `computer_toolset_20260801` with a bare entry and assumes close-ups stay off.

They don't: the toolset turns zoom on by default, so an entry without `configs` allows Claude to call `zoom`, the member tool for inspecting a screen region at full resolution. The developer has two valid choices. One is to implement the `zoom` action in the environment. The other is to keep the former behavior by disabling it:

```json
{
  "type": "computer_toolset_20260801",
  "configs": {
    "zoom": { "enabled": false }
  }
}
```

Sending `enable_zoom` is not an option, because the toolset rejects that field.